**Q: I'm testing a SOX control and I don't have a numbered list of the transactions, so a random number generator won't work. Is there a fallback?**

The audit-support skill in Anthropic's finance plugin, part of the knowledge-work-plugins repository, describes haphazard selection for this case. Haphazard selection means picking sample items without any specific pattern. The skill says to use it when random selection is impractical because there is no sequential listing of the population, and when the population is relatively homogeneous. Both conditions apply. Its advantages are that it is simple and needs no technology. Its drawbacks are that it is not statistically valid and that it is susceptible to the tester's unconscious bias. The skill assists with SOX workflows but does not provide audit advice, so qualified financial professionals should review the workpapers.